**Which in-session security checks consume Claude usage**

Extra model usage that appears after Claude finishes a turn or makes a commit can come from automatic security reviews. In Claude Code, the security-guidance plugin runs two model-backed reviews, one at the end of a turn and one on commits, and both are counted the same way as ordinary Claude requests. Only its third layer is free: matching patterns on each edit involves no model call. No particular plan is needed, since every plan includes access to the plugin.